**Q: Roughly what would the long-horizon coding agent demo's AWS stack cost me each month if I left every setting alone?**

About $105 per month, by the estimate in the infrastructure README of anthropics/riv2025-long-horizon-coding-agent-demo, the archived repository built for the AWS re:Invent 2025 demo. That figure covered the default configuration of 2 vCPU and 8 GB of memory. ECS Fargate, which runs the always-on container, made up most of it at ~$85. EFS storage, estimated at 50 GB, added ~$15. CloudWatch Logs came to ~$3, Backup to ~$2 and Secrets Manager to ~$0.40. These were the README's approximate numbers for those five AWS resources, and the repository is no longer being updated.